**Checking whether a prompt cache hit happened**

A developer who has turned on prompt caching in the Claude API can confirm that it works by reading the token counts on the response. In the TypeScript SDK, tokens that came out of the cache appear in `response.usage.cache_read_input_tokens`. Tokens stored in the cache by this request are reported as `response.usage.cache_creation_input_tokens`, and those that were not cached are in `response.usage.input_tokens`.

```typescript
const response = await client.messages.create({
  model: "claude-opus-5-6",
  max_tokens: 16000,
  cache_control: { type: "ephemeral" },
  system: "You are an expert on this large document...",
  messages: [{ role: "user", content: "Summarize the key points" }],
});
console.log(response.usage.cache_read_input_tokens);
```